Asking Claude in ordinary words to review your changes can be enough to start a bug review in Claude Code, with no slash command typed. Reviews can also start on a schedule, from a session-scoped scheduled task. In both cases Claude runs the bundled `/code-review` skill, and for the scheduled case the task's prompt is that command. Leave `ultra` out of the scheduled prompt, because the cloud review that `ultra` selects is never launched by a session-scoped scheduled task.